Blocking a Microsoft Purview sensitivity label in Claude Enterprise doesn't change anyone's access in Microsoft 365. The block governs what Claude will act on in the Microsoft 365 connector and in Claude for Excel, PowerPoint, Word, and Outlook. A person who could open a labeled file or email in Microsoft 365 before an Owner blocked its label can still open it afterward.